Less back-and-forth and a more targeted, finished market analysis are the reasons Claude may ask some things up front: which market to focus on, what geography to cover, what time horizon to use and which assumptions already exist. A plan follows, shown in the sidebar for review. Users can expect this sequence after sending the initial prompt for a market sizing task in Claude Cowork.